**Checklist: before sending a batch of Claude Enterprise invites**

A team of twelve is joining a Claude Enterprise (claude.ai) organization, and all of them should land in the Engineering group. Each person gets one call to the Admin API endpoint `POST /v1/organizations/invites`, here through the Python SDK:

```python
client = anthropic.Anthropic()

for email in ["ana@example.com", "ben@example.com"]:  # plus ten more
    invite = client.organization.invites.create(
        email=email,
        role="managed",
        rbac_group_ids=["rbac_group_01UvWxYzAbCdEfGhIjKlMn"],
    )
    print(invite.id, invite.email, invite.status)
```

Four checks come first.

1. **Seats.** If the plan draws members from a finite seat pool, each invite takes a seat from the lowest tier that still has one, and the API offers no tier parameter. When the pool runs out, the call returns 400 and purchases nothing. Add seats in the organization's plan management, then retry.
2. **Duplicates.** An address that already belongs to a member, or that has a pending invite, produces a 400 naming the existing resource. Rerunning the full list therefore fails for people whose invites are still pending.
3. **Scopes.** The Enterprise Admin API key needs `write:members`. A `role` of `managed` adds a requirement for `write:rbac_groups`.
4. **Groups.** `rbac_group_ids` is optional and holds `rbac_group_`-prefixed IDs of groups that are assigned when the person accepts. A non-empty list requires `write:rbac_groups` too, since joining a group can grant the permissions attached to its roles.

A successful call returns an object of `type: "invite"`. Its `id` begins with `invite_`, its `status` is `pending`, and `accepted_at` is null. It also carries `email`, `role`, `invited_at`, `expires_at` and `rbac_group_ids`.